Someone who wants to use Claude Code but prefers not to work in a terminal has another way to reach Anthropic's coding assistant. The condition is the plan, which must be Pro, Max, Ultra, Team or Enterprise. On one of those five plans, the person can open the Claude desktop app, where Claude Code is included in the Code tab.